**Attach Bundle when the Bundle is already attached**

The Attach Bundle endpoint of the Claude Tag beta organization API handles a repeated attachment by returning what already exists.

```
POST /v1/organizations/claude_tag/bundles/{bundle_id}/targets
```

If the Claude Tag Bundle is already attached to the requested Slack channel or Slack workspace, the response is the existing Bundle Target, the entry that represents the Bundle's attachment to that channel or workspace.